A math specialist circulating during work time needs a short checklist of skills to watch for, along with the errors that students are likely to make.

The `k12-lesson-plan-creation` skill (anthropics/k12-teacher-skills) fills both needs with two Learning Commons Knowledge Graph calls, each using the standard's identifier:

```
find_learning_components_from_standard(caseIdentifierUUID)
find_misconceptions_for_standard(caseIdentifierUUID, subject="Mathematics")
```

From the first, Claude takes up to 5 sub-skill descriptions, such as unknown positions and problem types. They are used directly as SWBAT ("students will be able to") bullets and as look-for row labels in the observation template, and the rest is discarded. From the second, Claude takes the 3 most relevant misconceptions and keeps only the student behavior and the teacher move for each, rewritten in its own words. If that call returns no results, Claude drafts 3 from training knowledge.